**If Anthropic's daily check says my customer-owned storage bucket is healthy, Transcripts and Safety Cases must be arriving too, correct?**

Not necessarily. The daily check can pass even while the IAM roles used for Transcripts and Safety Cases are failing. When those roles are the only thing broken, `status.healthy` on the bucket might stay as it was, and your organization webhook endpoint (beta, Claude API) might receive neither `external_storage.failed` nor `external_storage.recovered`.

Since the status field and the events can both stay quiet in this case, it needs monitoring on your side. Watch the bucket directly and confirm that Transcripts and Safety Cases objects keep appearing there.